**Q: I looped over the object from `client.messages.stream()` expecting strings and got event objects. I thought the stream was just the text?**

The stream carries more than text. In the Anthropic Python SDK, iterating a `MessageStream` directly yields events, and you tell them apart by checking `event.type`. For strings alone, use the `.text_stream` lens, an iterator over just the text deltas (the new fragments of text). Pick the loop that fits what you need:

```python
# only the text fragments
async for text in stream.text_stream:
    print(text, end="", flush=True)
```

```python
# events, told apart by type
async for event in stream:
    if event.type == "text":
        print(event.text, end="", flush=True)
    elif event.type == "content_block_stop":
        print(event.content_block)
```